A traveler planning several days in one destination has two ways to get a day-by-day itinerary through Claude. One is an automatic plan assembled from the destination's top activities, and the other is a customized plan that uses specific tours the traveler has already found. Both options come from the Civitatis plugin listed in the Claude marketplace.